**Plugins that follow users to a new organization**

An IT manager moves the sales team from one organization to another on a third-party (3P) deployment of Claude Desktop. He has been emailing each person a list of add-ons to switch back on by hand.

The setting `claudeAiImport.automatic3pImport` handles much of this. Claude Desktop v2.42304.0 (2026-10-15) changed it for 3P deployments to reinstall, without asking, the optional plugins that a user had switched on. It began covering any optional entry in `allowedPluginMarketplaces`, the list of permitted plugin sources, whether GitHub, git, or a URL on any host. Before, it covered only the gateway or bootstrap origin.

The condition is that the entry has the same source in the old and the new organization, so he should keep those sources matching. Computers that moved organizations before this version were included too, at their first launch with it.